**Use a turn-scoped system message for single-turn guidance**

A turn-scoped system message is the Claude Messages API mechanism for guidance meant for one turn only. Set `clear_at` when the message is first sent, include the beta header `mid-conversation-system-clear-at-2026-08-21`, and then leave the message in `messages`:

```json
{
  "role": "system",
  "clear_at": "next_user_message",
  "content": "The reader is on call: keep this reply under 50 words."
}
```

It stops rendering once a later user message exists, so there is no need to delete it afterward.